Different revenue questions call for different systems. Repeat purchase rate, order counts and revenue by SKU come best from Shopify; revenue per location or taken in person comes from Square; fees, refunds, subscription revenue and settlement timing come from Stripe and PayPal; and the realized figure that matches the books comes from QuickBooks. This mapping is the one used by growth-pulse, a skill in Anthropic's Small Business plugin, and it appears in that skill's data-sources reference.